**Hit my limit in Claude Code. I remember `/extra-usage`. Is that still how I get more, and what if I don't handle billing?**

That command is now called `/usage-credits`. Use it when you hit a limit, to configure usage credits or ask for them. It opens your usage-credits billing settings in the browser.

Members of Team and Enterprise plans who lack billing access get a different flow: the command sends a usage-credits request to their admin from the CLI.

At a terminal where no browser can open the page, such as over SSH, the command prints the URL. That printing requires Claude Code v2.1.205 or later.